While moving a session-renaming helper from AWS to Google Cloud, a freelance developer keeps hunting for the right value to put in the workspace header that her old code sent. She also cannot tell where the Google-specific part of the address ends and the familiar API path begins.

In the Managed Agents Update Session example (beta) for Google Cloud (Anthropic managed), the workspace is stated in the URL path. After `https://claude.googleapis.com/v1`, the path runs in this order:

1. `/projects/$ANTHROPIC_GOOGLE_CLOUD_PROJECT`, the project.
2. `/locations/global`, the location.
3. `/workspaces/$ANTHROPIC_GOOGLE_CLOUD_WORKSPACE_ID`, the workspace ID.
4. `/invoke`, the segment that precedes the API path.
5. `/v1/sessions/$SESSION_ID`, the API path itself.

That example sends no `anthropic-workspace-id` header at all. The header she remembers belongs to the Claude Platform on AWS example, which passes `anthropic-workspace-id: $ANTHROPIC_AWS_WORKSPACE_ID`.